Cost, token counts, web searches, tool calls and latency appear by default as the runtime fields of a hillclimb eval report on Claude Platform. A different selection is made by listing `PerfField` entries, each with an `id` and an optional `label` and `unit`, in the `perf_fields` array of `state.json`, the file the renderer reads. A grading rubric in prose has its own place in the same file: markdown text in the `metrics_md` string. Neither field is required.